A sales director has one account executive whose renewal preparation is far better than anyone else's. The method exists only in that person's head, and the director wants the whole team to be able to follow it.

Anthropic's deployment guide argues that Claude Cowork handles this through skills, which are encoded workflows in markdown files that tell Claude how a team does something. When an expert's workflow lives in a skill, the guide says, it stops being tribal knowledge and becomes organizational infrastructure.

A top account executive's renewal playbook is one of the guide's examples, next to the checklist senior counsel runs on every MSA and a RevOps lead's format for pipeline reviews. Once encoded, these let every person on the team work with the same context and processes. The guide says consistency improves because everyone runs the same playbook, and the playbook compounds as the team refines it.